**How to skip a version: going straight from Claude Fable 5 to Claude Fable 5.2**

Changing `claude-fable-5` to `claude-fable-5-2` crosses two releases, so the changes from both need attention.

1. **Leave the shared foundation alone.** Claude Fable 5, 5.1 and 5.2 all keep thinking always on, accept neither prefill nor sampling parameters, can stop with `refusal`, and have a 512-token cache minimum. The tokenizer, 1M context and 128K max output carry over. Default effort on Claude Fable 5.2 is `high`.

2. **Remove forced tool use.** A `tool_choice` of `any` or `tool`, which compels a tool call, began returning a 400 with Claude Fable 5.1 and does the same on Claude Fable 5.2.

3. **Work through the four breaks that Claude Fable 5.2 added over Claude Fable 5.1.**
   - Every account is subject to the history-editing check on altered earlier turns.
   - Its thinking blocks are unreadable to all earlier-released models.
   - The `computer_20251124` computer use tool gets a 400 outside Amazon Bedrock. Use `computer_toolset_20260801`.
   - With the advisor tool, a Claude Fable 5.2 executor (the model doing the task) takes only `claude-fable-5-2` or `claude-mythos-5-2` as its advisor.

4. **Review what arrived in between.** Claude Fable 5.1 introduced per-message `effort`, turn-scoped `clear_at` system messages, progress updates through `thinking.display: "updates"`, and content provenance. Claude Fable 5.2 has the same API surface as Claude Fable 5.1 apart from the breaks in step 3.

5. **Update cache cost estimates.** Reads fall from $1 per million tokens on Claude Fable 5 to $0.20 on Claude Fable 5.2, with Claude Fable 5.1 at $0.25. Writes on Claude Fable 5.2 are $10 per million tokens for 5-minute caching and $16 for 1-hour caching.